**Q: Before I archive a session with Abo Fles, is there a step that checks nothing we decided got lost?**

The Abo Fles plugin's `/close` command runs a close check before an archive. Its Claude marketplace listing says that the command writes Now and memory, then runs the evidence inventory:

```
memo.py close-check
```

After that, it lets the close agent judge the `Close:` rules and the chat's decisions. That agent is `abofles-close` (topic Close Check), and it works from the session's close-check inventory. It judges each `Close:` rule, and it judges every decision or standing rule said in chat against the memo, the work memo that the plugin includes.